An identifier that begins with `acen_`, such as `acen_01HXYZABCDEFGH`, refers to an Academy Enrollment, the record of one member's progress in one Claude Academy course. It appears as the `id` of an object that also carries `"type": "academy_enrollment"`. Objects of this kind fill the `data` array of the Claude API's beta List Academy Enrollments endpoint, `GET /v1/organizations/academy/enrollments`. The accepted credential is an Admin API key with `read:academy`, and the organization must be on Claude Enterprise. The endpoint is not offered to Claude Platform (Claude Console) organizations or those with HIPAA readiness enabled.